**We want one long-lived Claude Managed Agents session to kick off a workflow run every morning. Won't it be used up after ten days?**

No. A session can start any number of runs over its life. The default limit of 10 applies to runs open at the same time, and idle runs count as open. As long as earlier runs have ended, each morning's run fits.

A workflow run is one execution of a multi-agent program the agent writes (dynamic workflows, beta). If 10 are already open, the server refuses to start another. The agent's tool call gets an error, and your client receives a `workflow_run.error` event whose `error.type` is `max_workflow_runs_error`. To make room, wait for a run to end or ask the agent to stop one.